**I've configured plenty of OAuth apps and assumed the callback should point at our server's hostname. What redirect address does terminal login for self-hosted Claude Managed Agents really use?**

The standard value is a loopback address, `http://127.0.0.1/callback`. Register that URI on the native application in your identity provider, and developers can run `cma-server-admin login` with only the server URL.

Some providers need another redirect URI. In that case each developer adds the `-listen` flag that matches what you registered. For a provider that requires a port, where you registered `http://127.0.0.1:8123/callback`, the command becomes:

```bash
./cma-server-admin login https://cma.example.com -listen 127.0.0.1:8123
```

Microsoft Entra ID is the other case, pairing `http://localhost/callback` with `-listen localhost:0`. To see the remaining flags, add `-h` to the `login` command.